Getting an agent, skill, tunnel, or other workspace resource into a different workspace with the Anthropic Terraform provider can't be done as a move, and no resource can be relocated to a different platform, organization, cloud account, project, or region. One option is to create the resource again at the destination. If the destination already holds a resource to use, import it after removing the old entry with `terraform state rm`.